**Q: Does the claude-for-legal cold-call-prep skill throw its questions at you in random order, to mimic how unpredictable class is?**

No, they are ranked. The cold-call-prep skill in Anthropic's Law Student plugin works from the premise that professors cold-call in recurring patterns, which it sorts into five categories: Facts, Holding/rule, Reasoning, Application/hypos and Policy/theory.

Claude is told to pick 6-10 questions across those categories and rank them by likelihood of being asked first. The skill's reasoning for the order is that "Facts usually go first, then Holding, then the harder categories." It does concede that the actual cold-call can go anywhere, noting that it predicts patterns and professors surprise.